**Q: I thought `claude agents` was only an interactive screen. Is there any way to get the list of Claude Code sessions into a script, including finished background ones?**

There is. Plain `claude agents` opens agent view, the screen for monitoring and dispatching parallel background sessions, and opening that view needs an interactive terminal. Adding `--json` changes the behavior: Claude Code prints the active sessions as a JSON array meant for scripting.

```bash
claude agents --json
```

That output covers active sessions. To include background sessions that have already completed, add `--all` alongside `--json`:

```bash
claude agents --json --all
```